Talk to your Anthropic account team before creating an organization to hold your company's own Claude usage, since Legacy ZDR (zero data retention) might be missing from a new one at the start. Ordinarily you don't need a new organization: a third workspace, account, project, or subscription keeps your usage away from the traffic of ZDR-eligible and ineligible end customers. The separate organization, which saves you from moving your traffic twice, is for companies that intend to adopt Enterprise Frontier Safeguards.